# Teammate Notice: Refreshing Your Checkout After the Move to `anthropic` Python SDK 1.x

A notice along these lines helps once an upgrade from 0.x has merged and everyone's local environment still holds the old packages.

**Check your interpreter.** Version 1.x of the `anthropic` Python SDK requires Python 3.10 or later.

**Reinstall dependencies.** The `anthropic` requirement now targets 1.x, in the same pin style the project used before. The lockfile must be regenerated to match, so run the project's lock command if that has not been done, and then its install command. Do this before your next commit, since pre-commit hooks may need the new packages installed.

**Remove a dropped package.** `httpx-aiohttp` is no longer a dependency. If your environment has it, run:

```
pip uninstall httpx-aiohttp
```

**Expect a new name.** You will see `httpx2`, and it is legitimate. The original author of `httpx` is behind this maintained fork, Pydantic publishes it (`github.com/pydantic/httpx2`, version line 2.x), and the SDK uses it for HTTP. A manifest declares `httpx2>=2.0` when the project's own code imports the package. If you introduce it in another repository, add one line explaining where it comes from, because reviewers and supply-chain scanners flag unfamiliar names as possible typosquats.

**Confirm the result.** This command imports both packages and prints the SDK version:

```
python -c "import anthropic, httpx2; print(anthropic.__version__)"
```

With 1.x installed, run the type checker if the project has one configured, since nearly every missed call site appears as a type error. Run the test suite too if it works without credentials.